A newly hired engineer has to learn a codebase's architecture, dependencies and implementation patterns, and with an agentic coding tool the engineer can ask about them by querying the codebase directly. Anthropic says this shortens the period before new hires make meaningful contributions and works as a complement to traditional documentation. In "How to scale agentic coding across your engineering organization," Anthropic files this use under faster onboarding.